**No `tool_use_id` after an early parse error**

A `tool_use_id` links a `tool_result` to the tool call it answers. With `eager_input_streaming`, which streams tool input without Claude API validation, the SDK can raise a parse error before the `tool_use` block completes. This happens on the Python stream and in either tool runner (beta), Python or TypeScript. There is then no `tool_use_id` to answer, so an error `tool_result` cannot be sent. Re-issue the request instead.